Dispatchers at a regional bus company want delay notices drafted by Claude, and the Java team behind the scheduling system needs those calls to go through Amazon Bedrock with AWS credentials it already has. In the Anthropic Java SDK this is a choice of backend on the client builder:

```java
import com.anthropic.bedrock.backends.BedrockBackend;
import com.anthropic.client.AnthropicClient;
import com.anthropic.client.okhttp.AnthropicOkHttpClient;
import com.anthropic.models.messages.Message;
import com.anthropic.models.messages.MessageCreateParams;

void main() {
    AnthropicClient client = AnthropicOkHttpClient.builder()
        .backend(BedrockBackend.fromEnv())
        .build();

    Message message = client.messages().create(
        MessageCreateParams.builder()
            .model("global.anthropic.claude-opus-4-6-v1")
            .maxTokens(256)
            .addUserMessage("Announce a ten-minute delay on route 12")
            .build()
    );

    IO.println(message.content());
}
```

`BedrockBackend.fromEnv()` draws on the default AWS credential provider chain, so no keys appear in the code, and the request goes to `bedrock-runtime`. The model here is Claude Opus 4.6, which on Bedrock lacks support for API version `2026-10-21`, the default in the latest SDK. The team should pin the last major SDK version before that default.